**Choosing memory sync settings for a self-hosted `EnvironmentWorker`**

Claude Managed Agents (beta) copies attached memory stores into a self-hosted sandbox, and the SDK's `EnvironmentWorker` keeps the local files and the store in step. Two options control this: the sync interval and delete propagation. Python accepts them in the constructor or in the `client.beta.environments.work.worker()` factory, TypeScript in the options object, and Go in `environments.EnvironmentWorkerOptions`.

**How fresh must memory be?** The interval is `memory_sync_interval` in Python (seconds), `memorySyncIntervalMs` in TypeScript (milliseconds) and `MemorySyncInterval` in Go (a duration). Leave it alone for 15 s. Lower it, down to the 5 s minimum, when stale memory matters more than the extra memory-store requests.

**Do this worker's sessions ever attach stores?** Only if the answer is never should you pass `None`, `null` or a negative Go duration. That value switches memory support off completely, with no download and no sync. A session that has stores would run without them while its system prompt goes on describing them.

**Should local deletions reach the store?** Set `memory_sync_deletions`, `memorySyncDeletions` or `MemorySyncDeletions`:

| Situation | Value | Result |
|---|---|---|
| Deleted files should leave the store | `"enabled"` (default) | Deletes after a later sync confirms the file is still gone |
| You want to inspect deletions first | `"log_only"` | Same checks, but would-be deletes are only logged |
| Sync must never remove store files | `"disabled"` | Nothing is deleted from the store |

Uploads and downloads behave identically under all three values. A cautious rollout audits the logs from `"log_only"` before trusting `"enabled"`.